**Previewing events before they finish on Amazon Bedrock**

To show progress while an event is still being generated in a Claude Managed Agents (beta) session thread on Amazon Bedrock, a client can ask for early previews. These come as `event_start` and `event_delta` deltas ahead of the finished event, and they are delivered on a best-effort basis; the final event, once produced, holds the full content. A connection opts in through the optional `event_deltas[]` query parameter of the Stream Session Thread Events endpoint.